Auto mode in Claude Desktop on 3P relies on a safety check that reviews Claude's actions and blocks the ones it judges risky. Sessions ask the model provider, such as Google Cloud's Agent Platform, to carry out that review. Every request that asks for the review describes the session to the provider, and the description includes details such as folder paths and a user name.